**I'm adding a `case` to the Ruby SDK's streaming helper. What should the `else` branch do with something unexpected?**

Usually nothing. The anthropic-sdk-ruby CLAUDE.md asks hand-written code to degrade the way the generated converters do: handle what it recognizes and pass the rest through. Fallback arms stay no-ops unless the stream is genuinely malformed. Responses can carry enum values, block types and fields that the current SDK version doesn't model, so an unfamiliar value is not in itself an error. The guide singles out `MessageStream`, the tool runner and middleware as the places where this matters especially, because an exception there tears down the caller's response.